**Q: My eval scores wobble between runs and I use an LLM as the judge. How can I find out whether the judge is contributing to the noise?**

Hold its input fixed. The audit checklist in Anthropic's eval-audit-and-sweep skill says to run the grader two or three times on the same prediction/expected pair, meaning the same model output and the same reference answer. If the result changes, the eval has grader variance on top of model variance, which the checklist describes as especially common with LLM judges. Where the grader's nondeterminism is intentional, its variance should be measured and reported separately.